**Q: We're on a Claude Team plan with PingOne SSO. A colleague told me to check for an SSO/SCIM email mismatch. Is that our problem?**

No, that scenario can't occur on a Team plan. The Ping Identity email mismatch happens when SCIM provisioning (the automated creation of user seats from the identity provider) and SAML/OIDC single sign-on send Claude different email values. Team plans don't have SCIM provisioning, so there is no SCIM-provisioned email for the SSO email to disagree with. The issue applies to Claude Enterprise plans and to Console organizations that use SCIM provisioning, whether the identity provider is PingOne or PingFederate. Your colleague's advice fits those setups only.